**The file the agent kept trying to write**

Dmitri, who builds documentation tooling, has an agent on Claude Managed Agents (beta, Claude API) generate a very large file through a tool call. The turn ends, and the file does not exist, not even partly.

He checks `GET /v1/sessions/{session_id}/events` and finds a `session.error` event with `error.type` equal to `tool_use_limit_reached_error`. That error covers two limits, and its `message` states which one applied. Besides the limit on tool-use rounds, there is a limit on model responses in a row that each request a single tool call and are cut off by the model's output or context limit before the call is complete.

None of those cut-off calls runs, which accounts for the missing file. The stop also does not mean that a request failed: the turn ended because it reached this limit.